Section 1.1, Synopsis, of the NIH/FDA protocol template used by Anthropic's clinical-trial-protocol skill is laid out as a table of fields and descriptions. Its fields, in order, are Title, Study Description, Objectives, Endpoints, Study Population, Phase, Description of Sites/Facilities Enrolling Participants, Description of Study Intervention, Study Duration and Participant Duration. It is the first subheading under Section 1, Protocol Summary.